A game studio's infrastructure engineer maintains a custom verifier with a single hard-coded signature routine, and wants it to handle a second kind of signing key.

The verifier checks checkpoints, the signed notes served by the Access Transparency transparency log (beta) in the Claude Platform Compliance API. How a signature is verified depends on the `algorithm` field of the matching entry from `GET /v1/compliance/transparency_log/keys`:

- `ecdsa_p256_sha256` keys produce an ASN.1 DER ECDSA P-256 signature over the SHA-256 of the note body.
- `ml_dsa_65` keys produce an ML-DSA-65 signature, as defined in FIPS 204, over the note body with an empty context string.

The note body is every byte before the blank line, trailing newline included. The engineer branches on `algorithm` and picks the routine accordingly. Checkpoints served from February 5, 2027 carry both an ECDSA and an ML-DSA-65 signature.